# Code review: a group roster script that stops early

A colleague at a Claude Enterprise organization submitted a bash script that exports an RBAC Group's members with the Claude API's beta List RBAC Group Members endpoint. The RBAC Groups API is limited to Claude Enterprise organizations, so the plan is the right one. The submitted request was:

```bash
curl https://api.anthropic.com/v1/organizations/rbac_groups/$RBAC_GROUP_ID/members \
    -H 'anthropic-version: 2026-10-21' \
    -H "Authorization: Bearer $ANTHROPIC_API_KEY"
```

**Comment 1: the page size is the default.** No `limit` query parameter is set, so each response holds up to 20 items. `limit` is optional and accepts values from 1 to 1000. A larger value cuts the number of requests for a big group.

**Comment 2: `has_more` is never read.** That boolean in the response reports whether more results lie in the requested page direction. The script treats the first response as complete without checking it.

**Comment 3: no follow-up request exists.** Each response carries `next_page`, a token that is either a string or null. The script should hand that token back through the optional `page` query parameter, also a string, to get the following page.

A follow-up request, with the previous response's `next_page` value saved in `NEXT_PAGE`, looks like this:

```bash
curl "https://api.anthropic.com/v1/organizations/rbac_groups/$RBAC_GROUP_ID/members?limit=1000&page=$NEXT_PAGE" \
    -H 'anthropic-version: 2026-10-21' \
    -H "Authorization: Bearer $ANTHROPIC_API_KEY"
```

**Requested change:** leave `page` off the first call, then repeat the second form with each fresh token for as long as `has_more` is `true`. Raising `limit` to 1000 does not replace the loop, because a group can outgrow a single page.